# Folder or S3 bucket: where to keep Claude Desktop on 3P logs

Claude Desktop on third-party (3P) can send session activity to an OpenTelemetry Collector that your organization runs. When you want to analyze usage later, have that collector write the logs it receives to files. Two exporters do this job, and both ship in the OpenTelemetry Collector's contrib distribution.

| | Local folder | S3 bucket |
|---|---|---|
| Exporter | File exporter | S3 exporter |
| Where files land | `/var/log/claude-otlp` | `desktop/year=<YYYY>/month=<MM>/day=<DD>/hour=<HH>/minute=<mm>/` in the bucket, with `s3_prefix: desktop` and `marshaler: otlp_json` |
| Preparation | Create the folder before restarting the collector and let the collector's account write to it | Give the collector credentials that can write to the bucket |
| Who gets access | Only the collector's account and the people who analyze the files | Only the people who analyze the files read the bucket |

**Choosing the folder.** A collector that runs in a container needs the folder on a volume that outlives the container.

**Choosing S3.** OTLP JSON files show up under the date-and-time path once the collector has restarted and someone has run a task or a Code session.

**True for both choices.** The new exporter joins the logs pipeline next to any exporters already there. It receives everything that enters the pipeline, so the files include logs from other applications that send to the same pipeline, not only Claude Desktop's.

Access needs to be tight in either location because Claude Desktop's records identify the user. When content capture is turned on through the `otlpContentCapture` key, the records also carry content such as what people type and what Claude answers, and every other exporter in the logs pipeline receives that content as well.